Web, React Native and Electron count as wrapper platforms for the Zoom Meeting SDK, and they need additional runtime and bridge checks. A React Native developer should also settle at the outset whether the app really embeds the Meeting SDK or merely uses a REST `join_url`. Both points belong to step one, "Confirm Integration Surface", of the Meeting SDK React Native preflight runbook in the partner-built Zoom plugin for Claude.